**Q: My understanding is that fallbacks for Claude are purely a server feature, so if a provider doesn't offer them my C# code is out of luck. Correct?**

No, the SDK has a client-side option. Version 0.5.0 of Anthropic.Vertex, the Vertex AI package of the Anthropic C# SDK, was released on 2026-06-09 and added client-side fallbacks middleware. It is intended for API providers that do not support server-side fallbacks, and it works on the client side instead of on the server.

That release brought the server-side variety as well: it added support for claude-mythos-5 and claude-fable-5 with server-side fallbacks on refusal. The middleware is the piece meant for providers where server-side fallbacks are unavailable.